A freelance bookkeeper who writes small Python scripts wants to try Claude's document-generation examples on her own laptop tonight. She has an Anthropic API key and needs the exact commands, in order.

The Claude Skills Cookbook, in Anthropic's anthropics/claude-cookbooks repository, is set up by cloning the repository, moving into its `skills` folder, creating a virtual environment (recommended), installing dependencies, configuring the key and launching Jupyter:

```bash
git clone https://github.com/anthropics/claude-cookbooks.git
cd claude-cookbooks/skills
python -m venv venv
source venv/bin/activate  # On Windows: venv\Scripts\activate
pip install -r requirements.txt
cp .env.example .env
# Edit .env and add your ANTHROPIC_API_KEY
jupyter notebook
```

If her laptop runs Windows, she activates the environment with `venv\Scripts\activate` instead of the `source` line. The `.env.example` file is a template, so she copies it to `.env` and adds `ANTHROPIC_API_KEY` there. Once Jupyter opens, she starts with `notebooks/01_skills_introduction.ipynb`.